A choir director has an audition sign-up sheet in PDF form with printed rows and small tick boxes but no places to type. To put each singer's details in the right row, she needs exact positions for the words, rules and squares on the page.

Anthropic's anthropics/skills repository includes a pdf skill with a script for non-fillable forms like this one:

```
python scripts/extract_form_structure.py <input.pdf> form_structure.json
```

The resulting JSON file has four parts. `labels` holds every text element with its exact coordinates, given as x0, top, x1 and bottom in PDF points. `lines` holds the horizontal lines that define row boundaries. `checkboxes` holds the small square rectangles that are checkboxes, with their center coordinates. `row_boundaries` holds the top and bottom positions of rows, calculated from the horizontal lines. The skill's FORMS.md tells Claude to try this extraction first and then check the results.